**One call per label, or can a project get its cost center and team together?**

Together. With the beta Admin API for Claude Enterprise project tags, one update request sets or changes several tags on a claude.ai project. Each entry pairs a tag key name with its value. In the Python SDK:

```python
client = anthropic.Anthropic()

project_tags = client.beta.organization.apps.projects.tags.update(
    "claude_proj_01KGp4eZNug9ri4kE35RSppq",
    tags={"cost_code": "CC-4410", "team": "research"},
)
```

Only the tags you name are touched, so any other tag on the project keeps its value. The request also succeeds or fails as a whole: if the API refuses `team`, for example, `cost_code` isn't applied either and the project stays as it was. The Admin API key needs the `write:project_tags` scope, and the SDK sends the `ce-project-tags-2026-10-09` beta header for you.